**Q: Our platform's EFS workspace is ready and I'm itching to fire a few test calls at it. We haven't signed anyone up yet, though. Is it fine to start testing?**

Wait for one more thing. A company that offers Enterprise Frontier Safeguards (EFS) to its customers on Claude Platform should send test requests only after Anthropic has approved its first user profile. Two routes lead to that approval. You can onboard your first customer, or you can use one user profile for your whole application. For the second route, create the workspace in the Claude Console, which can request approval of that application-wide profile. Start testing once Anthropic has approved the profile.